Sofia leads a platform team that is about to release a Model Context Protocol (MCP) server to the rest of the company. A teammate has submitted a batch of reusable instruction templates. Some are vague, one has nothing to do with what the server does, and none has been tried out. She needs criteria for the review.

These templates are MCP prompts, the sets of user and assistant messages that a server defines for clients. Five practices apply when creating them:

- Keep each prompt relevant to the server's purpose.
- Test it thoroughly before deployment.
- Write clear, specific instructions.
- Design it to work well with the available tools.
- Consider which arguments users will need to provide.

With this list, Sofia can drop the unrelated prompt, send the vague ones back for sharper wording, and require testing of the whole batch before the server is deployed.